To avoid serving half-written files, the developer of a comic-script formatter downloads each agent result twice and compares the sizes. The same app shows an error whenever the result is not found on the first look.

Neither behavior suits Claude Managed Agents (beta). Files that the agent writes to `/mnt/session/outputs/` enter the session's Files API list shortly after writing ends, sometimes a few seconds after the session goes idle. A missing output therefore calls for a short delay and another listing. Once a file is in the list, its upload is complete, so the double download can go.

This Python SDK call is the one to repeat after the pause:

```python
files = client.beta.files.list(
    scope_id="sesn_abc123",
    betas=["managed-agents-2026-04-01"],
)
```

`scope_id` holds the session ID, and filtering by it requires the `managed-agents-2026-04-01` beta header.